A birdwatching app sends a push notification when a rare species is spotted nearby, and Claude Haiku 5.5 (`claude-haiku-5-5`) writes the text. The drafts arrive as small essays on plumage and migration, so the developer added a script that keeps only the first sentence. Sometimes that sentence omits the location.

Anthropic's recommended way to get shorter responses from Claude is prompt engineering, meaning that the prompt itself is written to steer the model toward the length the product needs. The developer can remove the script and state the target in the instructions:

```text
Write a push notification about this sighting.
Use one sentence of at most 20 words.
Name the species and the location.
```

Because Claude Haiku 5.5 is asked for a short message in the first place, it composes the whole notification for that length, and no script discards part of it afterwards.